**Seeing the SDK request behind a Console experiment**

A developer who wants to try a Messages API parameter and then read the complete SDK request alongside the response can do so in the Claude Console. Each run shows both, no Messages API parameter is missing, and templates give working demonstrations of features, code execution and web search among them. This tool is playground, found at platform.claude.com/playground. Anyone searching for Workbench should look there, because Workbench became playground on August 18, 2026.